Per-run approval and a measurement budget are the two ways to authorize spending on Claude API cost-optimization tests. Under per-run approval, each run that exercises the model, whether the baseline or a lever's validation pass, is explicitly approved beforehand with its expected cost stated. Under a measurement budget, approval is given once for an amount that covers all of the runs. Either way, no billed test run starts without explicit consent.